The `/apollo:prospect` skill in the Apollo plugin for Claude Code and Cowork extracts four company filters from the user's description of an ideal customer profile (ICP). Industry or vertical keywords go to `q_organization_keyword_tags`. Employee count ranges go to `organization_num_employees_ranges`. Company locations fill `organization_locations`, and any specific domains fill `q_organization_domains_list`. This mapping happens in the skill's first step, which converts natural language into structured filters.